**Q: Some entries in my Claude API file list have a `scope` object. What's it telling me?**

It tells you the context in which the file was created. In metadata returned by List Files (`GET /v1/files`) in the Claude API's beta Files API, `scope` is an optional `BetaFileScope` object that can also be null. It has two fields: `type`, which is `"session"`, and `id`, the ID of the scoping resource, such as the session ID. Its shape looks like this, with a placeholder ID:

```json
"scope": {
  "id": "id",
  "type": "session"
}
```

To list only the files associated with one scope, send that scope's ID in the `scope_id` query parameter of the same endpoint.